**Packaging specialized instructions for reuse in the Claude API**

A developer who wants Claude to handle a specialized task better can put the instructions, along with any supporting scripts and resources, into one folder that Claude loads dynamically. The instructions go in a file named `SKILL.md`, which sits at the center of the folder. One upload is enough, and after it any `messages.create` request can have the package attached, provided code execution is enabled on that request. The Claude Platform calls such a folder a Skill.